`2026-10-21` is an API version that Claude Models on Google Cloud (Google managed) accepts as the value of `anthropic_version` in a cURL request. The other accepted value is `vertex-2023-10-16`. Whichever is chosen, it goes in the request body rather than in a header, as in this body that selects the API version:

```json
{
  "anthropic_version": "2026-10-21",
  "max_tokens": 1024,
  "messages": [{"role": "user", "content": "Hey Claude!"}]
}
```